**Comparing two ways of returning custom tool results: environment key or Google Cloud credentials**

A custom tool in Claude Managed Agents is one whose execution belongs to your code, and a self-hosted sandbox's worker can take that role. How the worker authenticates depends on where the agent runs.

*With the environment key.* The environment key authorizes posting custom tool results. A worker that holds it has no use for a Claude API key, which therefore stays off the worker host. The Python SDK client is built like this:

```python
environment_key = os.environ["ANTHROPIC_ENVIRONMENT_KEY"]
async with AsyncAnthropic(auth_token=environment_key) as client:
    ...
```

*With Google Cloud credentials.* Claude Models on Google Cloud (Anthropic managed) differs in two respects. You write the worker yourself, and it uses Google Cloud credentials in place of the environment key. Your code must send the output of each custom tool as a `user.custom_tool_result` event.

*Permission outcomes.* Each custom tool call has a permission outcome. The SDK worker acts on that outcome, though only in certain SDK versions, so confirm that yours is among them. A worker written by hand should be built to act on the outcome too, and that covers every worker on Claude Models on Google Cloud (Anthropic managed).

*Release status and retention.* The feature is in beta on the Claude API and on Claude Platform on AWS, under the header `managed-agents-2026-04-01`. It is not eligible for zero data retention (ZDR), with a single exception for self-hosted Managed Agents under Legacy ZDR. Sessions are stateful resources, and a transcript persists until you delete it.